Every morning a ski-trip planner scrapes resort pages and pastes the text into its prompt, and the scraper breaks whenever a page is redesigned. The developer wants Claude to find current snow reports without that script.

The web search tool in the Messages API does this. It gives Claude real-time web content: the API runs the searches, and the final answer carries citations. The basic version, `web_search_20250305`, is one entry in the request's `tools` array. With the Python SDK and `claude-opus-5-6`:

```python
import anthropic

client = anthropic.Anthropic()

response = client.messages.create(
    model="claude-opus-5-6",
    max_tokens=4096,
    messages=[{"role": "user", "content": "How much snow fell at Lake Tahoe this week?"}],
    tools=[{"type": "web_search_20250305", "name": "web_search", "max_uses": 5}],
)
print(response)
```

The optional `max_uses` value caps this turn at five searches. If an administrator has disabled web search for the organization in the Claude Console, the request fails with a 400 error.